A wrapper script in a Claude Code self-hosted environment that builds a new environment for the session's Claude Code child process has two kinds of address to preserve. One is the Anthropic API address used for session-scoped calls, held in `SESSION_INGRESS_URL` and `CLAUDE_RUNNER_API_BASE_URL`; copy both, noting that only runners on v2.1.339 or later hand the latter to wrappers. The other is the location of the runner's proxy-authorization listener, found in `CLAUDE_CODE_RUNNER_FORWARDER_ORIGIN` whenever that variable is set. It needs both the runner and the child at v2.1.339 or later. The self-hosted feature is in public beta for Team and Enterprise plans.